To query bioactive compound data from Claude Code, the setup begins in Claude itself, where ChEMBL must be connected first. Claude Code then needs to be signed in to that same Claude account (`/login` switches accounts) and restarted. The check is the `/mcp` command: look in the claude.ai section of its list, and choose "Show unused connectors" at the end of that section when the entry is missing. The entry to look for is the ChEMBL connector.